Hooks, MCP server commands, and scripts in a plugin bound for the Claude plugin directory may only use files located within the plugin folder, which is where `.claude-plugin/plugin.json` lives. Component paths in the manifest must likewise point inward, and one that points outside blocks submission. The title in the validation report depends on where the `..` appears. A command or script that climbs out with it gets **Command reaches above the plugin folder**, and a `plugin.json` path with it gets **Path climbs out of the plugin**.